Zero retention and 30-day retention are different terms, and the difference decides access to one Claude model. Claude Fable 5.2, model ID `claude-fable-5-2`, requires that data be retained for 30 days. An organization that operates under Legacy ZDR (legacy zero data retention) therefore can't use it on those terms unless Anthropic has given express authorization. No other exception applies to this model-specific rule.